**Q: My Claude agent's context window fills up from three directions: bulky web results, dozens of tool definitions, and stale history. Is there one fix for all of it?**

Claude Platform has a separate feature for each.

For web content, dynamic filtering has Claude write and run code that filters search results, or content fetched from the web, before any of it reaches the context window. It exists for both the web search tool and the web fetch tool.

For tool definitions, the tool search tool lets Claude search your tool catalog and load only the definitions it needs.

History that is already in a Messages API conversation is the job of context editing, which clears selected content, such as old tool results or old thinking blocks, as the conversation grows.